An incomplete bid leaves a visible trail in the claude-for-manufacturing plugin. Each mandated field the supplier omitted is named in the required list `fields_missing`, which can be empty only when the bid conforms. The bid is labelled `off_format` or `conforming` in the `conformance` field. If a request asking the supplier to restate has been drafted for the buyer to send, a boolean turns true, though that signals a draft and not a sent message. The supplier-bid contract calls that boolean `restatement_requested`.